Cloud administrator Kenji stores credentials in a managed secret service and wants his self-hosted Agent Proxy to fetch them. He needs to tell the network team which destinations the proxy's machine must reach.

Whenever the Agent Proxy uses its cloud identity, a secret manager, OAuth 2.0 client credentials, or JWT bearer credentials, it calls external services for them, and those need outbound access. They include:

* AWS STS and AWS Secrets Manager
* Google Cloud's token hosts
* `secretmanager.googleapis.com`
* the token URL of each OAuth credential

One more host applies if Kenji supplies a Google Cloud service account key through a secret reference in the proxy's secrets file: he must allow `oauth2.googleapis.com`. Those token requests, like OAuth 2.0 token requests, connect directly without following `HTTPS_PROXY`.